**Memo to the hiking-app team: what the February 17, 2026 Claude API release meant for trail lookups**

Our trail assistant searches the web for conditions and fetches park pages. Four changes from that date touched it.

The first was a model. Claude Sonnet 4.6 launched as a balanced model that combined speed and intelligence for everyday tasks. It delivered improved agentic search performance while consuming fewer tokens, and it supported extended thinking. Search is most of what our assistant does, so it became the candidate to test.

The second concerned the search results themselves. Web search and web fetch gained dynamic filtering, in which code execution filters results before they reach the context window. The release credited it with better performance and reduced token cost.

Third, finance asked whether running code alongside those tools added a charge. API code execution became free when used with web search or web fetch. The condition matters: if we later run the sandbox by itself, for example to compute elevation statistics with no web tool involved, that is standalone usage and is priced separately. Sandboxed code execution improves model capability and token efficiency.

The last item was cleanup. The web fetch tool, code execution tool, memory tool and tool use examples stopped requiring a beta header, and the web search tool was available with none. Fine-grained tool streaming had already lost its header requirement on February 5, 2026, for every model and platform.